**In the Python version of Anthropic's orchestration mode example, how does `run_bash` signal failure? I expected to have to catch exceptions for timeouts and bad exit codes.**

Both come back as return values. `run_bash` is the function that executes the Claude API bash tool's commands locally, and it returns a pair, `(output, is_error)`. A timeout is caught inside the function and yields a "command timed out" message with `is_error` set to `True`. A nonzero exit status also counts as an error, and the output gains an `(exit code N)` prefix. A command that prints nothing produces the placeholder `(no output)`. The relevant lines, with truncation omitted:

```python
except subprocess.TimeoutExpired:
    return f"command timed out after {BASH_TIMEOUT_SECONDS}s", True
output = (proc.stdout + proc.stderr).strip() or "(no output)"
if proc.returncode != 0:
    output = f"(exit code {proc.returncode})\n{output}"
return output, proc.returncode != 0
```